**Our org already has ZDR with Anthropic. Can I add HIPAA myself in the Claude Console?**

No. The self-serve HIPAA configuration, which uses Anthropic's standard Business Associate Agreement (BAA) in the Claude Console, is unavailable to any organization that has a zero data retention (ZDR) arrangement. To learn how the BAA applies when an organization has ZDR, read the HIPAA Implementation Guide at https://trust.anthropic.com/resources.

When planning, note that the two arrangements don't have to be combined. For handling protected health information on the Claude API, HIPAA readiness is the one to use, and ZDR is not additionally required.